# Questions and answers on the MCP Tasks Extension

These answers describe SEP-2663 (created 2026-04-27, status Final), which lets an MCP server turn a `tools/call` into a task that the client polls. The current MCP specification is the authority for changes made after finalization.

**Where does a client say that it can handle tasks?**
It says so on the `tools/call` request itself. The extension identifier `io.modelcontextprotocol/tasks` is listed under `extensions` in the client capabilities inside `params._meta`:

```json
"_meta": {
  "io.modelcontextprotocol/clientCapabilities": {
    "extensions": {
      "io.modelcontextprotocol/tasks": {}
    }
  }
}
```

**My server wants confirmation before it starts. Should it create a task and then ask?**
Input needed ahead of the `CreateTaskResult` (the reply that hands out a task), such as an answer that determines whether to proceed, goes through the SEP-2322 multi round-trip request flow on the original request. The `inputRequests` and `inputResponses` fields serve input needed while the task is executing.

**Does an input request disappear once the client has seen it?**
It does not. `inputRequests` reflects all of the task's outstanding server-to-client requests at the moment of the poll. A client that calls `tasks/get` before the user has responded gets the same entry back, and it is advised to deduplicate entries sharing a key so that the user experience stays clean.

**Why does the task ID appear in an HTTP header as well as the body?**
On the Streamable HTTP transport, the `Mcp-Name` header holds the task ID so that intermediaries and load balancers can direct subsequent requests for that task to the server instance where its state lives. Reaching that instance is typically required for correct behavior.